`STOP_BC_STREAM_REVOKED` is value 8 in `RTMS_STOP_REASON`, the Zoom RTMS enum of stop reasons, and it means the stream was revoked. The RTMS data types reference in the Zoom plugin for Claude (anthropics/knowledge-work-plugins) attaches a warning to this reason that assets must be deleted when it occurs. The entry reads:

```
8  STOP_BC_STREAM_REVOKED  Stream revoked (delete assets!)
```